A case theory written on the day a matter is opened is only a working hypothesis. It should be confirmed with outside counsel before any filing or material communication relies on that framing. To keep this warning next to the theory itself, the narrative file `matter.md` places an `SME VERIFY` tag after the initial theory paragraph. The template containing the tag is defined in the `/matter-intake` skill of the litigation-legal plugin in anthropics/claude-for-legal.